A physician working in global health is designing a low-cost intervention. It will not rewrite textbooks or equip other labs, so he wonders how to argue that it is valuable.

The Typical Invention/Application framework in the Optimization Function Selection skill of Anthropic's bio-research plugin fits his case. Its axes are how much good is done and for how many people, and the skill describes it as useful for translational work, frugal science and global health.

It gives three examples: the Foldscope, a paper microscope accessible to millions of students globally; a neglected tropical disease intervention, measured in quality-adjusted life years per $100; and a medical device, measured by the number of patients who can access treatment.

The physician would answer its key questions. What problem does this solve? How many people have it? How much better is their life if it is solved? What is the cost per person helped?